**Should the ZDR Deny use `"Resource": "*"` like the Anthropic managed policies do? Only one of our Claude Platform on AWS workspaces needs it.**

No, name that workspace by its ARN. The managed policies apply to `"*"`, but the feature lockdown for Zero Data Retention (ZDR) data targets a specific workspace:

```json
{
  "Effect": "Deny",
  "Action": [
    "aws-external-anthropic:CreateBatchInference",
    "aws-external-anthropic:CreateFile"
  ],
  "Resource": "arn:aws:aws-external-anthropic:us-west-2:123456789012:workspace/wrkspc_01AbCdEf23GhIj"
}
```

Replace the region, account ID and `wrkspc_...` ID with your own; the region is the one the workspace is bound to. Two cautions apply. The statement stops only the creation of batches and files, and other batch and file actions are not denied unless listed. It must also sit next to an Allow policy, since a Deny-only policy grants nothing.